# Troubleshooting guide: symptoms of a bad QuickBooks number

Each symptom below matches a trap documented in `small-business/shared/quickbooks-report-traps.md`, a file shared by the skills of Anthropic's Small Business plugin.

**Symptom: the oldest aging bucket is empty on a top-N call.**
An aging report groups unpaid balances by age, and `top_n` limits the rows returned. In a measurement the file reports from one ledger on one day, `top_n = 10` gave `summary.totalReceivables` of USD 25,907.38 with USD 0 in the 91+ bucket. Without `top_n`, the total was USD 37,054.65 with USD 467.00 in that bucket. The limited call understated receivables by 30% and silently hid the one genuinely bad debt.

**Symptom: gross margin is exactly 100%, or expenses are zero against real revenue.**
The file's sanity check, to be run before publishing any margin figure, says either sign means the profit-and-loss summary trap fired. The figure is then recomputed from the rows instead of being reported.

**Symptom: one customer is listed twice among the top customers.**
The QuickBooks sales-by-customer summary gives a customer with sub-customers both a parent summary row and a separate total row carrying an identical figure, and the report's own top-customer list includes both. Concentration figures derived from a naive reading are all overstated. The file notes that the stakes are highest where concentration goes to a board.

**Symptom: every product shows zero growth.**
`qbo_accounting_get_sales_by_product_summary` ignores the dates it is given, so asking for this quarter and for last quarter produces the same number both times. Each growth rate computes to exactly zero and the trend reads as flat, whatever actually happened. A section titled "top and bottom performers this quarter" built on this call is really a year-to-date list.